**Q: Quick newbie question: I keep seeing "beta header" mentioned for some Claude features, like the advisor one. What is that actually for?**

A beta header gives you early access. On Claude Platform, beta headers let you use experimental features and new model capabilities before they become part of the standard API.

The advisor tool is one such feature. It lets a faster executor model get strategic guidance from a higher-intelligence advisor model in the middle of generation, and its status is beta. Its beta header is `advisor-tool-2026-03-01`, which the Messages API requires for this tool. Sending that header with a Messages API request is how you get access to the advisor tool while it remains in beta.